A developer on a recipe app is moving a weekly job, which tags recipes by cuisine, from one-at-a-time calls to bulk submission. While drawing the new data flow, she copies an old note: "send, receive, nothing left behind." She stops to check whether the note describes the bulk route.

It does not. The Message Batches API, at `/v1/messages/batches`, is not eligible for zero data retention (ZDR). A batch is processed asynchronously, so its inputs and outputs have to be stored on the server until the batch completes and the results are retrieved. Request and response data is retained for up to 29 days after the batch is created.

Her diagram should show that storage step. To shorten the period, her job can download the tags and then remove the processed batch with `DELETE /v1/messages/batches/{batch_id}`.